**Q: Who ends up doing the token and certificate work on an MCP tunnel, me or the software?**

That depends on which of two credential-provisioning modes you choose for MCP tunnels on Claude Platform (research preview). With programmatic access, the recommended mode, the tunnel stack in your network does it: it mints short-lived API tokens from your identity provider, fetches the tunnel token, and generates and registers a CA certificate automatically. In manual mode the work is yours. After creating the tunnel you get the token, generate a CA certificate and register it, then supply the token and your server certificate to the stack as secrets. Manual is fully supported, and the Helm and Docker Compose deploy guides each have a **Without programmatic access** tab. Renewing the server certificate stays your job even with programmatic access.